The bare value `42`, with no surrounding object, is a valid structured tool result under SEP-2106, the Final Model Context Protocol (MCP) proposal created on 2026-01-06:

```json
42
```

The `everything` server's demo tool that places this number directly in `structuredContent`, the result field, is `get-count`. To describe it, the tool declares `z.number()` as its `outputSchema`, so the root of the result schema is a primitive type instead of an object. Clients that predate the proposal may break on primitives, and for that reason servers sending them have to include the JSON serialized in a `TextContent` block.